To give every teammate the same MCP servers in Claude Code, commit the `.mcp.json` file to the repository; to track down configuration problems, use the `--mcp-debug` flag. Native GitHub operations are enabled by the GitHub CLI, `gh`, and browser MCP servers call for the Puppeteer/Playwright CLI, so both are prerequisites worth recommending. This advice is from the configuration tips of claude-automation-recommender, the skill in the claude-code-setup plugin of anthropics/claude-plugins-official.